# How to Review and Revoke "Always Allow" Sites in Claude in Chrome

Selecting "Always allow actions on this site" on a Claude in Chrome permission prompt gives Claude ongoing permission for that website, so it can carry out multiple actions there without asking you each time. The option is intended only for sites you completely trust, because Claude may take unintended actions across a website that has been granted it. The extension settings let you check which sites hold this status and take it away.

## Open the Permissions page

1. Click the Claude extension icon.
2. Click the three dots in the upper right corner of the side panel.
3. Select "Extension settings." You land on the Permissions page.

## Work through the page

1. Look under **Your approved sites**, which shows the websites with "always allow" status.
2. For each one, decide whether you still trust it completely.
3. Revoke permissions for any specific website that no longer meets that standard.
4. Check your permission history, which is available on the same page.

## What a site on the list does not cover

An "always allow" grant has limits. Three protected actions still need your explicit approval on such a site:

- Downloading a file
- Entering potentially sensitive information into a page
- Granting authorizations

If Claude stops to ask before downloading a file from a site that appears under **Your approved sites**, the permission is working as designed.

These steps apply to Claude in Chrome on any plan that includes it: Pro, Max, Ultra, Team, or Enterprise.